The hillclimb report generator builds reports for an eval hill-climbing loop, the process of improving a Claude-powered app through repeated runs of a fixed eval. It reads the `.claude/hillclimb/<flow>/` directory tree directly. For that reason the file names and field names of the default layout, such as `_state.json`, `results.jsonl` and `summary.json`, are an exact contract and not a suggestion.